Brightdeck, a slides plugin for Claude, is not limited to new presentations. It can also add slides to a deck the user already has, or edit existing decks. According to its Claude marketplace listing, new slides match the deck's existing fonts, colors and layouts, "so the rest of the presentation stays exactly as your team built it." One listed feature is adding new slides to an existing PowerPoint without breaking its design.